# How to tell whether a proxy or gateway is behind a Claude Code 400 error

A proxy or LLM gateway is a service that sits between Claude Code and the API, configured through `ANTHROPIC_BASE_URL`. It can put content into a request or a conversation that Claude Code didn't create. Three clues point to it.

## A system message in a refused position

```text
API Error: 400 messages.6: role 'system' must precede an 'assistant' message or end the array; ...
```

Seeing this error means the refused system message is one that Claude Code can't remove, most often because a proxy or gateway inserted its own. Check the version first: before v2.1.280, Claude Code didn't recognize this wording, so its own system messages could also cause the error, and every following turn failed with it.

To confirm the origin:

1. When the error repeats on every turn behind the proxy, connect without the proxy and see whether it stops.
2. Run `/clear` to open a fresh conversation. An error that returns there comes from the request path, not from the saved conversation.
3. Report the error to whoever operates the proxy or gateway.

## Encrypted search blocks

Claude Code's own WebSearch tool stores results as plain text. Encrypted web-search blocks, named in errors such as ``Invalid `encrypted_content` in `search_result` block``, therefore usually arrive through a proxy or gateway that ran hosted web search itself. Send these errors to the operator as well.

## Tool content from another provider

A third-party proxy that translates another provider's tool calls into the API's format can leave tool content in the session file that the Anthropic API rejects. Claude Code v2.1.246 and later strips it only when connected directly to the Anthropic API. Through a proxy, or on a different provider, the history loads exactly as saved.